Looking only at sessions will not reveal a firing that never managed to create one. Claude Managed Agents (beta) covers that gap by logging every trigger attempt of a deployment, good or bad. A rejected attempt leaves an `error` whose `type` explains the rejection. An accepted attempt leaves a `session_id`, which leads to the session's event stream or webhooks as usual. These logged attempts are called deployment runs, and their IDs begin with `drun_`.